Finishing registration in the Claude Console doesn't open a Linked billing (beta) app to all customers. The app stays in testing, its initial state, until it goes live, and during that period most people have no way to link it. A developer who wants a pilot customer to link early has to make sure that person appears on the app's **Test users** list.